Players of a browser-based mystery game sign up with nothing but a nickname, then interrogate suspects whose replies come from the Claude API. The studio wants Anthropic to be able to distinguish one player's traffic from the rest. A programmer assumes this means adding a form for real names and emails and passing the answers along.

No such form is needed for this purpose. User profiles let Anthropic tell each end customer's traffic apart, and creating or using them doesn't require sharing identifying information about end customers with Anthropic. The studio creates a user profile for each player, Anthropic returns an opaque ID, and the game server sends that ID with every request made for that player. A restriction or a ban can then apply to one player's user profile instead of the studio's whole organization.